Debugging a tool call sometimes means seeing its input while it is being generated. In the Anthropic Ruby SDK for the Claude API, start from a new stream created with `tools:` and loop over it with `stream.each`. That loop delivers a mix of raw events and helper events, so most of the work is filtering. The events to keep are instances of `Anthropic::Streaming::InputJsonEvent`, and the value to print from each is `partial_json`, a fragment of the input.

```ruby
stream.each do |event|
  next unless event.is_a?(Anthropic::Streaming::InputJsonEvent)
  print(event.partial_json)
end
```